An event-ticketing startup is shutting down an old organization, and an engineer searches for a call that clears its record of Anthropic access events. There is none. The endpoints of the Access Transparency transparency log (beta) are read-only, so customers can neither delete nor amend an entry.

Anthropic does not delete entries either, and the log never expires. It is kept after an organization stops using Access Transparency and even after the organization is deleted, because removal of entries is exactly the change that the log exists to detect. Entry bundles contain each event's leaf fields (the event fields committed to the log), so those fields last as long as the log.

The Compliance API Activity Feed works differently: Access Transparency events there follow the feed's retention, which is 6 years.